**`ant beta:worker` and Amazon Bedrock**

`ant beta:worker` is a command of `ant`, the official CLI for the Claude Platform, and it is not supported on Amazon Bedrock. Bedrock is the backend the CLI uses when you name a region with `ANTHROPIC_BEDROCK_REGION` or `--bedrock-region`. The command is likewise unsupported on Google Cloud, Claude Platform on AWS and Microsoft Foundry.